A product counsel assessing a biometric feature asks Claude to find precedent, and the firm's connected research database comes back nearly empty. She worries that the draft might quietly fill in cases from somewhere less reliable.

The feature-risk-assessment skill in Anthropic's product-legal plugin, from the claude-for-legal repository, has a rule called "No silent supplement." When a query to the configured legal research tool returns few or no results for the regime or precedent the assessment needs, the skill tells Claude to report what was found and stop. Claude is told not to fill the gap from web search or from model knowledge without asking first. The reason is that a lawyer decides whether to accept lower-confidence sources. In her case, the skill's instruction is to show the thin results and put the choice of next step to her.